**Do MCP connector tools or server tools work as async calls?**

*One of the tools I reach through the MCP connector is slow. Since async tools exist on the Messages API now, I figured I could mark that call as running too. Same for server tools?*

Neither works. An async call is one whose first `tool_result` has `status: "running"`, and only a custom tool defined in the request qualifies. Calls to server tools and to tools of the MCP connector are excluded. So is a call to the wait tool (`wait_20261101`), which Claude uses when it has nothing to do or say until a result arrives. One more exclusion concerns who made the call: if Claude's code made it through programmatic tool calling, it can't be async.